The canary ramp plan is something Claude proposes in Anthropic's On-Call Kit where a team uses feature flags. It is ready to execute and names the flag, the percentage steps, the hold time at each step and the single metric that aborts the ramp. The kit never touches a flag; it writes the plan a human runs. The human cross-examines, chooses and deploys, or approves a gated action. Verification follows under the label "watch it land": Claude polls the affected metrics until baseline and posts confirmation.